**Q: Which part of the Claude Academy Vertex AI course has prompt caching? And images?**

Both are in the "Features of Claude" module of "Claude with Google Cloud's Vertex AI". That module covers extended thinking, image support, citations and prompt caching. Caching gets the most room, with three lessons: "Prompt caching", "Rules of prompt caching" and "Prompt caching in action". Extended thinking, image support and citations have one lesson each. You will find the module sixth in the course, between "Retrieval Augmented Generation" and "Model Context Protocol", and its last item is a quiz on features of Claude.